**Does a small model like Claude Haiku 5.5 even have effort levels? I need it to follow a long formatting spec to the letter.**

It has all five: `low`, `medium`, `high`, `xhigh` and `max`. On Claude Haiku 5.5, effort is the main control for how much the model thinks, and with that its quality, latency and cost.

For your spec, use `high`. That is the level for strict instruction following, and also for knowledge work and longer agent tasks. Since the Messages API default is `medium`, you need to send `output_config={"effort": "high"}` (Python SDK syntax).

For most other work, agentic coding included, `medium` is the suggested start. Claude Haiku 5.5 is aimed at high-volume, latency-sensitive tasks such as classification, extraction and routing.